What If the Lookout Built This is a plugin listed in the Claude marketplace, at claude.com/marketplace/plugins/what-if-the-lookout-built-this. Its listing credits it to Lex from SigmaStudioz. The plugin includes one skill, which carries the same name in lowercase, hyphenated form: `what-if-the-lookout-built-this`. According to the listing, the plugin gives a plain-verdict review when a user asks to have the Lookout take a look.